A product manager for a coaching app is writing tickets for a feature that lets each coach link a Zoom account. She needs the whole sequence, from the first click to long-term use, so that no step is missed.

That sequence is the Zoom User OAuth 2.0 flow, meant for applications acting on behalf of individual users. The Zoom plugin's Authentication Guide, in Anthropic's `knowledge-work-plugins` repository, lists seven steps. First, the user clicks "Connect to Zoom". Second, the app redirects to the Zoom authorization URL. Third, the user grants permission. Fourth, Zoom redirects to the app's callback with a code. Fifth, the app exchanges that code for an access token. Sixth, the app uses the access token for API calls. Seventh, the app refreshes the token when it has expired, which happens after 1 hour.